# Claude Science Capacity Planning: Questions from Research IT

*Which machine hosts Claude Science?*
Whichever macOS or Linux machine it is installed on. Anthropic's application runs a daemon there and presents its UI in the browser. A scientist's laptop, a lab Linux box, an HPC login node, and a cloud VM in the organization's tenancy are all possible hosts.

*What traffic leaves that host?*
The files themselves remain in place and are read there. Content that the agent reads during an analysis is sent as context to Anthropic's API, subject to the plan's data-use and retention commitments. An OS-level sandbox with deny-by-default network egress controls everything else that goes out.

*Can jobs run on other machines?*
Yes. Within a session, the agent can dispatch jobs to an SSH host, to a SLURM cluster (batch directives are written automatically), or to a serverless GPU account supplied by the user. Claude Science's human-approval broker, the component that gates actions such as code execution, also gates these targets. Research IT can therefore restrict which hosts a group's install may reach.

*How much plan usage should be expected?*
Anthropic calls the product token-intensive, since scientists routinely keep several long agentic analyses going in parallel. Heavy use consumes at a rate comparable to heavy Claude Code use, and heavy individual users should be expected to need Max- or Ultra-tier limits. Users can track consumption at Settings → Usage.

*How does hosting differ for Claude.ai and Claude Cowork?*
Anthropic hosts both as SaaS products. Cowork is a signed desktop application for macOS and Windows, and it reads only those local folders to which the user explicitly grants access. When workloads have to run inside an organization's own cloud perimeter, the typical route is to build on the Claude Platform via Amazon Bedrock, Google Vertex AI, or Microsoft Foundry.